**Doesn't Claude decide whether to run a shell command written inside a skill? I don't see why it bumps the plugin's rating.**

The command can run before Claude sees anything. When a skill or command contains shell-command syntax below its frontmatter, Claude Code can run that command before it sends the text to Claude. It runs where the member's session runs, which can be the member's own computer. The Claude Enterprise Plugins API lists this as a privileged condition, so a version that is not `remote` gets `reach: privileged`. Literal syntax is not required: text that an argument or a plugin option can turn into such a command counts as well.